**Q: My Keycloak realm is configured for our self-hosted Claude Managed Agents deployment. Can I let agents use it now?**

Test it first. Before the realm goes into use as the authorization server for the deployment's workload authorization grants (the grants that the deployment signs and Keycloak accepts), run the tests for accepting grants. That includes the tests belonging to the deployment's operator, so your own checks as Keycloak administrator are only part of the job.

Keycloak doesn't check the `typ`, `agent_id`, or `resource` values of a grant. The realm setup compensates with a required `platform` claim, one user per agent, and a realm dedicated to one MCP server. Run both sets of tests on that configuration before use.